**I saw the Verified label on ANJU Singapore Property Search. That means Anthropic has confirmed who the developer is, right?**

Right. In the Claude marketplace, Verified is a developer tier, and plugins with that tier come from developers whose identity Anthropic has verified. ANJU Singapore Property Search carries the Verified tier. The developer behind it is Shark Bunny Studio Pte. Ltd., which the listing names as the plugin's maker. If you are browsing the marketplace by category, the plugin appears under two of them, Travel and Websites. The plugin itself is for searching, comparing and checking Singapore homes for sale and for rent on ANJU (anjuspace.com).